**Should image data be a data URI?**

*From web work I'm used to `data:image/png;base64,...` strings. I plan to put one in the `data` field of the image block my Claude Agent SDK tool returns and skip the MIME type, since it's already in the prefix. OK?*

No, on both counts. The `data` field takes raw base64 only, so strip the `data:image/...;base64,` prefix. The `mimeType` field is required.

An image block in a custom tool result has three fields: `type` set to `"image"`, `data` as a string of base64-encoded bytes, and `mimeType` as a string such as `image/png`, `image/jpeg`, `image/webp`, or `image/gif`.

```typescript
{ type: "image", data: buffer.toString("base64"), mimeType: "image/png" }
```